**Killed a misbehaving sandbox on our self-hosted Claude Managed Agents server, and the same tool call ran again. What did I miss?**

Most likely the pause. When the session's agent isn't paused, a new sandbox can repeat the tool call that you were trying to stop. The order for a manual stop on self-hosted Claude Managed Agents is therefore fixed: pause first, stop the sandbox second. Make sure that you pause the session's own agent. That agent can be a coordinator, so look up which agent the session belongs to before you act. Once it's paused, stop the sandbox again, force-stop the session's work item (its entry in the environment's queue), and revoke and replace the credentials that the sandbox could read.